The night before a donor event, a nonprofit's communications officer spots two problems in an animated explainer: the number of families served is out of date, and one caption disappears before anyone could read it. She wonders whether she must start over. The explainer was made with Claude Motion, which Anthropic announced in beta on October 8, 2026 for Team and Enterprise plans. Claude Motion animates text, charts, shapes, and images by writing code instead of calling a video generation model. Anthropic's changelog spells out the consequence: "Because it is code, any word, number, or timing stays editable." Both of her problems fall within that list. The families-served figure is a number she can change, and the caption's time on screen is a timing she can lengthen.